**Q: To tighten a tool's permission policy for one conversation, do I have to publish a new version of my agent? I'd hate to affect everybody else who uses it.**

No new agent version is needed. Claude Managed Agents (beta) lets you update a session's `agent.tools` and `agent.mcp_servers` after the session has started, and that includes permission policies and per-tool web settings such as domain filters. The change is session-local: it holds for that session and leaves the underlying agent as it was.

Two conditions apply. The session has to be `idle`, and no workflow run can be open; an open run, whether running or paused, makes the update return a 400 error. Each array that you send fully replaces the current one, so include the entries you want to keep.